A law student who wants a case brief that fits the layout of their own outline can type "brief [case]", ask "what's the holding in" a decision, say "case brief", or simply paste the case. Those requests are the intended triggers for the case-brief skill, part of the law-student plugin in the anthropics/claude-for-legal repository that Anthropic publishes on GitHub. The student can also invoke it directly and pass a case name, a citation or the case text:

```
/law-student:case-brief
```